**Tool calls that your application executes**

When a tool call is carried out by your own application instead of in the sandbox, the restrictions on it come from the code you wrote. Setting a permission policy on the tool restricts it only if the application acts on each call's outcome; code that ignores the outcome gains no limit from the policy. Tools that work this way in Claude Managed Agents (beta) are custom tools.